Always allow is a tool permission in Claude's Microsoft 365 connector under which Claude may use the tool without asking anyone first. That reach includes "Automatically approve" mode and some scheduled tasks, for example a cloud scheduled task set to "Automatically approve" or a Claude Code routine. A tool left on Always ask behaves differently in unattended work: scheduled tasks in the cloud may wait for approval, or they may finish without that tool.